`user_actor` is an `actor.type` value in the Claude Compliance API Activity Feed. It appears when a signed-in claude.ai or Claude Console user took the action, and it carries `email_address`, `user_id`, `ip_address` and `user_agent`. The label is not proof that the person acted. Processes that Anthropic runs on a user's behalf can be recorded as `user_actor` for that user instead of as `system_actor`, the type for automated background processing.